**Q: In my experience the plater often sets the delivery date more than our machines do. Does the quote-build skill in Claude for Manufacturing account for that?**

A: It does, and it shares your view. In the skill's cost buildup, outside processing means heat treat, plating or coating done by a vendor. The line cites the vendor price and the date of that price, and it notes the lead time the work adds. The stated reason for recording lead time is that outside processing is frequently the constraint on the promised date rather than the machining. This line is one of seven in the buildup made by Anthropic's plugin.